Picture two faulty inputs to a `get_weather` tool that expects a string `location`, streamed through the Claude TypeScript SDK's beta tool runner. The first parses to an object whose `location` is a number. The second is not parseable as JSON in any way. They fail in different places. The second one makes the `for await` loop over the runner reject, and the application has to catch that error. The first one is stopped quietly before `run`, provided the tool was defined with a Zod schema, because the runner validates inputs for tools made with `betaZodTool`.

```typescript
inputSchema: z.object({ location: z.string() }), // checked before run
```